An infrastructure lead at an energy utility is drawing the network diagram for a maintenance-planning agent that will run on the utility's own servers. Two boxes are blank: where the model calls go, and how the team obtains the software.

The product in question is self-hosted Claude Managed Agents, launched on November 12, 2026. With it, an organization runs the whole Managed Agents service on its own infrastructure and stores agents, sessions, and session history there.

For the first box, the self-hosted server sends model requests to a provider that the customer chooses. Anthropic is the default, so the diagram should show traffic to Anthropic unless the utility picks another provider.

For the second box, access is by request. The lead contacts the utility's Anthropic account team to ask for it.